Anyone building request parameters for `client.beta().messages()` in the Claude API's Rust SDK (in beta) might look for a params type with a `Beta` prefix, as `BetaMessageParam` and `BetaFallbacksParam` have. The params type has no such prefix. It is called `MessageCreateParams`, just like its non-beta counterpart in `anthropic::types::messages`, and beta code must import it from `anthropic::types::beta::messages`. User turns for it are written as `BetaMessageParam::user("Hello")`.

```rust
use anthropic::types::beta::messages::{BetaFallbacksParam, BetaMessageParam, MessageCreateParams};
```